# Choosing an Electron Scenario in the Zoom Plugin: A Decision Guide

A developer building an Electron desktop app on the Zoom Meeting SDK can match the project to one of the scenarios in the Meeting SDK Electron skill of the partner-built Zoom plugin for Claude, found in Anthropic's `knowledge-work-plugins` repository. These questions point to each one.

**Is the app mainly a way to start and join scheduled meetings?** That is the desktop internal meeting client. Users sign in to your app, your backend mints the SDK JWT (a JSON Web Token), and the Electron app embeds join and start. Mute, video, chat and share are handled by controllers.

**Must meeting artifacts be captured and passed to an internal compliance pipeline?** The compliance-focused recorder assistant fits. Operator accounts enter through a controlled join flow, the recording and raw data modules do the capturing, and the data then moves to that pipeline.

**Will support agents work through a queue of sessions?** Look at the support operations dashboard. Agents join their sessions from the desktop app and assist with the participants, chat and share modules, while waiting room and host control automation manages the queue.

**Should the app show live summaries and action items?** The AI-assisted desktop meeting copilot covers this. It joins through the Electron SDK, passes input from raw data or AI-related modules to local or remote AI services, and presents the live summary and extracted actions in a side panel.

When a project needs raw data, the destination settles the choice: a compliance pipeline indicates the recorder assistant, and AI services with a side panel indicate the copilot.